A knowledge cutoff is the date up to which a Claude model's training data extends. Anthropic is constantly updating Claude's data, but each individual model still has a cutoff of its own. Claude Opus 5, for example, was trained on data up until May 2026, and Claude Haiku 4.5 on data up until July 2025. Either model may not be aware of events or information from after its respective date.